**You call it a "hard" ceiling, so spend can never go a cent above it. Correct?**

Not quite. A Claude Managed Agents (beta) session budget bounds new work and isn't an exact stopping point. The request in flight when the cap is crossed still finishes, so a session capped at `"50"` (50 cents) can pause showing a `list_cost` of `"53"`. That result is expected and is not a billing error.

Model spend past the cap is at most one model request for each thread. The tool calls in that request's response also run, and their web searches and running time add to list cost, the session's total at public list rates. Size the cap with that margin in mind.